Claude extends an inherited spreadsheet model by following the patterns that the original author set up. The extended spreadsheet matches the original conventions, which keeps the file coherent. Claude also writes comments on any new formulas that it adds. In the workflow that Claude Academy describes, this extension step comes after Claude has explained the model and the user understands its structure.